**Q: What do I walk away with after going through the bio-research plugin's parameter fixation workflow?**

The deliverable of the Parameter Fixation Strategy reference in Anthropic's bio-research plugin is a 2-page Parameter Strategy Document. Page 1 is titled "Current State and Analysis" and opens with a parameter inventory template. The inventory has a row for each of four parameters (system, question, tool and application) and columns for current status, strategic rationale and flexibility. The template's first rows show the intended format, with bracketed placeholders to fill in:

```
| Parameter | Current Status | Strategic Rationale | Flexibility |
|---|---|---|---|
| System | Fixed: [X] | [Why] | Can float if: [condition] |
| Question | Floating: [Y,Z] | [Why] | Constrained by: [X] |
```